**`linked_billing_required`: check for `passthrough`**

The third cause to check for `403 linked_billing_required` in Claude Platform linked billing (beta) is the user profile's `access_type`. An organization that Anthropic has limited to billing customers gets this Claude API error when the value is anything other than `passthrough`. Update the profile with this field:

```json
"access_type": "passthrough"
```

Expect a delay, because the new value can need about 10 minutes to take effect.